Claude in Chrome can unsubscribe a user from senders during a Gmail cleanup instead of only deleting their messages. This is meant for senders that keep filling the inbox. The request can cover a group defined by a threshold, as in this follow-up prompt: "For the retailers with more than 15 emails, go through and unsubscribe me instead of just deleting. I don't want to continue receiving these messages."